**JSON for pinning a proxy**

To make Claude Desktop on 3P (1.44121.1 or later) use one proxy regardless of OS settings, a single JSON entry is enough:

```json
{
  "egressProxyUrl": "http://proxy.example.com:8080"
}
```

This form is valid in a local configuration file on macOS, Windows or Linux. The app picks it up after a quit and reopen. For a managed Linux deployment, the entry sits next to the existing settings in `/etc/claude-desktop/managed-settings.json`.